**Why passing the save to an Owner is a bad idea**

After the claude.ai Security posture page blocks a save, reloading or asking an Owner to attest instead may seem natural. Two things can go wrong when the attestation has a comment that the organization cannot see. The attempt can be blocked again, since reloading changes nothing and all members able to attest can be affected, Owners among them. Alternatively the save can go through and erase a comment that was never displayed. This is the refusal whose message says the page "no longer shows" the comment for your organization.